**Questions from a finance and operations team about Claude on Google Cloud**

*Who runs the service we are paying for?*
That depends on the offering. With Claude Models on Google Cloud (Anthropic managed), Anthropic operates the Claude API. With Claude Models on Google Cloud (Google managed), Google operates Claude models as part of Agent Platform, a Google Cloud service. Either one is used through your Google Cloud project.

*Where do the charges show up?*
They show up on your Google Cloud bill in both cases, but by different routes. The Anthropic managed offering is billed through Google Cloud Marketplace. Google Cloud bills the Google managed offering as Agent Platform usage.

*Will we end up with an Anthropic organization?*
Only the Anthropic managed offering brings one, and it is a new Anthropic organization for your project. The Google managed offering has none. What it needs is the Agent Platform API, `aiplatform.googleapis.com`, enabled on the project.

*Which company controls our rate limits?*
The company in the offering's name does. Anthropic manages rate limits for the Anthropic managed offering, and Google Cloud manages them for the Google managed offering. A charge that appears on a Google Cloud bill therefore does not tell you who sets the limits.

*Which console should our administrators open?*
Start in the Google Cloud console either way. For the Anthropic managed offering, look for the option labeled **Anthropic managed**. Its management console is the Claude Console at `platform.claude.com`, which you open from the Google Cloud console. For the Google managed offering, look for Claude models in Model Garden, and manage it in the Google Cloud console itself.